**Trying a photocopied score sheet before writing an app**

A chess club's webmaster has a tournament score sheet scanned to `scan.pdf`. Before building an upload feature, he wants to see what text `claude-opus-5-6` returns for it, without hand-writing JSON or pasting an encoded blob.

Anthropic's `ant` CLI handles this in one command. The user message holds a document block and a text block. The document's `data` field is an `@file` reference, a quoted string starting with `@` that `ant` replaces with the file's contents. Because a PDF is binary, it is base64-encoded automatically.

```sh
ant messages create --model claude-opus-5-6 --max-tokens 1024 \
  --message '{role: user, content: [
    {type: document, source: {type: base64, media_type: application/pdf, data: "@./scan.pdf"}},
    {type: text, text: "Extract the text from this scanned document."}
  ]}'
```

The reference works here because `--message` takes a structured value. On plain scalar flags, `@path` is not reliable.